tinyshop's `RULES.md`, part of the sample data in Anthropic's claude-cookbooks repository, has three rules under "Messages". A customer who opted out gets no email of any kind. One failing event handler never stops the others, and every handler that is subscribed when an event is published gets it exactly once. No digest is sent when nothing is pending.